The product pages of an online furniture shop are meant to show descriptions from Claude. The developer expected the reply to be a plain string, and she also wants to record how many tokens each call used.

A Messages API response from the Claude API is a JSON object:

```json
{
  "model": "claude-opus-5-6",
  "id": "msg_...",
  "type": "message",
  "role": "assistant",
  "content": [{"type": "text", "text": "..."}],
  "stop_reason": "end_turn",
  "stop_sequence": null,
  "stop_details": null,
  "usage": {"input_tokens": 21, "output_tokens": 305}
}
```

The wording she wants lives in `content`, which is an array of blocks, so she reads the `text` field of blocks whose `type` is `"text"`. Token counts are in `usage`, split into `input_tokens` and `output_tokens`. The object also carries the `model`, a message `id`, and three fields about stopping: `stop_reason` (such as `"end_turn"`), `stop_sequence` and `stop_details`.